**One case, ten points: the arithmetic of a ten-input eval**

With ten inputs run once each, every case in a pass/fail eval is worth ten percentage points. If one inconsistent case passes on Monday and fails on Tuesday, the Claude app's pass-rate falls from 80% to 70% although nothing in the app changed. This swing from a single flaky case is the weakness of any eval with fewer than fifteen inputs, and it explains why fifteen is the approximate minimum for a first input set.